**Is `.fallbacksDefault()` my only choice in the Claude Java SDK? Our team lead wants the fallback model spelled out in code.**

No, you can name the models yourself. A refusal fallback is a model that the Claude API can turn to when a request, for example one to Claude Fable 5.2, is refused. Replace `.fallbacksDefault()` with `.fallbacksOfFallbackParams(...)`, which takes a list holding one `BetaFallbackParam` per model:

```java
// on the beta MessageCreateParams.builder()
.fallbacksOfFallbackParams(List.of(
    BetaFallbackParam.builder().model(Model.CLAUDE_OPUS_4_8).build()))
.addBeta(AnthropicBeta.SERVER_SIDE_FALLBACK_2026_07_01)
```

This example names Claude Opus 4.8. The feature stays in beta in either form, so the call goes on the beta `MessageCreateParams` builder used with `client.beta().messages()`, and the `server-side-fallback-2026-07-01` header is still added through `.addBeta(...)`.